**A reconnect that claims success but doesn't work**

Aiko, a freelance web developer, is puzzled: she typed a reconnect command in Claude Code, it reported success, and her claude.ai connector still fails with `claude.ai rejected the session token`.

Order is the problem. That error means claude.ai rejected the token from her Claude Code login, and reconnecting before signing in again leaves the connector in the same state. The two reconnect routes also report differently while the token is rejected. The **Reconnect** option in the `/mcp` panel says `your claude.ai session token was rejected`. The typed `/mcp reconnect <server>` form reports a successful reconnect even though the token is still rejected, which is what misled Aiko.

She should sign in first and reconnect second:

```text
/login
/mcp reconnect <server>
```

Reconnecting from the `/mcp` panel after `/login` works as well.